**`tools` in Create Agent (Claude Managed Agents on Amazon Bedrock, beta)**

`tools` is an optional body parameter of `POST /anthropic/v1/agents`, the beta request that creates a Managed Agents agent on Amazon Bedrock. It is an array of tool configurations, and it determines which tools are available to the agent. The array holds at most 256 entries. Sending `null` has the same effect as sending an empty array.

```json
{
  "name": "research-helper",
  "model": "us.anthropic.claude-sonnet-5-5",
  "execution_identity": {"type": "aws_role", "role_arn": "<role ARN>"},
  "tools": [{"type": "memory_toolset_20261030"}]
}
```